**Q: I assume I have to get a Reddit API key and set things up before Reddit MCP Buddy will work. Right?**

No. According to its listing in the Claude marketplace, Reddit MCP Buddy, the plugin for browsing Reddit in Claude Desktop, needs no API keys and requires "zero configuration." The listing says it "works instantly in anonymous mode," which means you can start searching posts and exploring communities without supplying credentials. Authentication does matter for one claim in the listing: the rate of up to 100 requests per minute is stated as applying with authentication. Getting started, though, calls for neither a key nor any setup, by the listing's account.